## The streaming tool runner and input it cannot parse

`client.beta.messages.tool_runner(..., stream=True)`, the beta tool runner in the Claude API's Python SDK, never calls a tool function on unparseable input. A `ValueError` surfaces instead while the application iterates the stream for that turn. The handler encloses the entire `for ... in runner` loop, and recovery means building a new runner from a history that the application copied as it went.

```python
try:
    for stream in runner:
        for event in stream:
            ...
        # copy this turn into history
except ValueError:
    ...  # start a new runner from history
```